A ferry operator's booking app has two jobs for Claude: look up seat availability in the company's own database, and calculate how full each crossing was last season. The developer assumes that both need handler code on her servers.

Only the first does. Seat lookup is a user-defined tool in the Claude API: she supplies its name, description and input schema, and when a response contains a `tool_use` block (Claude's request to call that tool), her application runs the query and sends back the result.

The calculation suits the code execution tool, which is a server-side tool. Server-side tools run on Anthropic's infrastructure, so her application executes nothing client-side for it. She includes the definition in `tools`, and the code runs in a sandboxed container:

```json
{
  "type": "code_execution_20260120",
  "name": "code_execution"
}
```